**The four buckets of the speed-to-lead skill, compared**

Anthropic's Small Business plugin includes a speed-to-lead skill that has Claude place inbound inquiries into four categories, called buckets. They differ in how well the inquiry fits the owner's profile of acceptable work, whether there is time pressure, and what happens next.

**Hot: route to a human now.** The inquiry fits the profile and also shows urgency. Five default signals mark it:
- explicit timing, such as "this week," "urgent," or "our system is down"
- a named budget or an approved project
- a question about availability or start dates
- a repeat customer or a named referral
- a deal size well above the owner's average

**Qualified: reply and book.** The fit is there, as with Hot, but without time pressure. This is the default for most good inquiries.

**Unclear: reply with one question.** Here the fit cannot be judged, because the inquiry gives too little information to sort. Claude's reply asks the single question whose answer changes the outcome, never a form or a string of questions. What service, where, and when are the most common resolving questions.

**Out of scope: reply honestly, refer on.** The inquiry asks for the wrong service, lies outside the area, is too small, or concerns something the owner does not do. The skill insists that these still get an answer, one that says plainly it isn't a fit and names someone who is when possible. Its reasoning is that owners get real referral flow back, and that the alternative is a public review complaining nobody replied.